A travel-booking agent was tuned to condense its conversation early, at 20,000 tokens. Its developer is upgrading the `anthropic` Python SDK from 0.x to 1.x and needs to know where that number goes now.

In 0.x the number was `context_token_threshold` inside the tool runner's `compaction_control`. That client-side compaction is removed in 1.x. With server-side compaction (the `compact_20260112` edit, beta `compact-2026-01-12`), the threshold becomes the `value` of the `trigger`. The API minimum for the trigger is 50,000 input tokens, so 20,000 must be raised to 50,000:

```python
# Before (0.x)
runner = client.beta.messages.tool_runner(..., compaction_control={"enabled": True, "context_token_threshold": 20_000})

# After (1.x)
runner = client.beta.messages.tool_runner(
    ...,
    betas=["compact-2026-01-12"],
    context_management={"edits": [{"type": "compact_20260112", "trigger": {"type": "input_tokens", "value": 50_000}}]},
)
```

A threshold already at or above the minimum, such as 100,000, is copied over as it stands.